A birdwatching app turns field notes into tidy sighting logs with the Claude API, and its developer already has an eval, a scored set of test cases. A `/claude-api cost-optimize` pass gave her a shortlist of five cost levers, but she suspects that better ideas exist outside that list.

With an eval in place, she can test for savings in two ways. The cost-optimization workflow has its own validation step, which takes the levers already on the shortlist and measures them one change at a time, keeping or reverting each against the eval. The other way is `/claude-api hillclimb` with the goal "Cut cost per request", which runs its own search for improvements. Checking the five known ideas is a job for the validation step. Looking beyond them is a job for `/claude-api hillclimb`.